JDK 25 compact source files are the format of Anthropic's code examples for the Anthropic Java SDK. They use a bare `void main()` entry point and print with `IO.println()`. The SDK itself supports Java 8 and later, so an example can be adapted to an earlier JDK with two edits. Change each `IO.println(...)` to `System.out.println(...)`, and move the body into `public static void main(String[] args)` inside a class:

```java
public class Main {
    public static void main(String[] args) {
        // example body goes here
        System.out.println("Hello, Claude");
    }
}
```